**The 20-item page cap when listing on Amazon Bedrock**

Twenty items per page is the most that a memory store list operation returns in the beta Claude API on Amazon Bedrock when the request uses the `full` view. A list request starts from the `basic` view unless the caller selects otherwise, and the cap of 20 is tied to choosing `full`. The selection is made with the `view` parameter, of type `BetaManagedAgentsMemoryView`, which governs whether each returned `memory` or `memory_version` comes with its `content`.